**A shared client wrapper enables Resumable Messages on every call, and our paused web search turns sometimes fail with a 400 on resume. Related?**

It can be. Resumable Messages are a beta feature of the Claude API, and they change how you continue a response that stopped with `pause_turn`, the stop reason returned when the API pauses its server-side tool loop on a long-running turn.

Without the beta, you pass the paused response back as-is in the next request. If the request enables Resumable Messages, you continue the paused response with its resumption token. A continuation request that enables the feature but carries no token can return a 400 error. Check whether your pause handler sends the token, since the wrapper turns the feature on for continuations as well.